An incident commander at a software vendor is rewriting her runbook and must decide which tasks AI models may take on during a breach involving an agent. Anthropic's Zero Trust for AI agents guide offers one rule: "automate the bookkeeping around incidents, not the decisions." Under it, models should take notes, capture artifacts, pursue parallel investigation tracks and draft the postmortem. Three kinds of call belong to people: the containment calls, the disclosure calls and the customer-comms calls. In her runbook, then, a model can gather evidence along several lines at once and prepare the write-up, while she and her colleagues decide how to contain the incident, what to disclose and what to tell customers.